# Connected folders in Cowork

Connected folders are the folders on your computer that you've connected for Claude to use in Cowork. The folders themselves stay on your computer. Claude reaches only the ones you've connected, does so through the Claude Desktop app, and can get to them only while that app is open. The boundary doesn't cover everything, though: computer use (where Claude clicks, types, and navigates your screen), desktop extensions, and local MCP servers aren't limited to those folders.